While reviewing a colleague's pull request, a cloud engineer notices that the new agent's Terraform file never says which identity the agent's runs act under. She wonders whether something is missing.

The relevant argument is `execution_identity` on the `anthropic_beta_agent` resource in the Anthropic Terraform provider (public beta). It sets the execution principal, the identity used for runs of a Claude Managed Agents agent. The argument is optional, and three inputs lead to the same result: omitting it, sending null, or sending `{"type": "service_account"}` all store the default. Her colleague's file is therefore valid and stores the default.

The argument's nested schema has two options, `service_account` and `aws_role`. The `aws_role` option takes a `role_arn`, the ARN of an IAM role such as "arn:aws:iam::123456789012:role/my-agent-runner", with a maximum of 2048 characters.